Routing is a multi-LLM workflow that dynamically selects a specialized LLM path based on the characteristics of the input. Anthropic's Claude Cookbook notebook "Basic workflows" (December 2024) lists it as the third of three patterns, after prompt chaining and parallelization, and uses customer support ticket handling as its example. The path is decided from what each input contains rather than fixed in advance. The Python implementation in the notebook is a conceptual sample, not production code.